Up to 150 seconds can pass while a Python SDK self-hosted worker handles a stop request in Claude Managed Agents (beta). That limit is a total, spent waiting on tool calls the worker has no way to cancel. When the time runs out, each unfinished call gets an error result while the tool itself keeps running. The tools affected are synchronous custom tools, the ones declared with `@beta_tool`.